# Describing sound as data in Claude Code mod themes

A theme in a Claude Code mod, the plugin type that customizes Claude Code's interface, can include sound. The mod ships no audio file. It describes each sound as layers of tones and noise in a `sound` object passed to `$.theme.set`, and the Claude Desktop app generates the audio. Playback is limited to the Desktop app's Code tab on Claude Code v2.1.329 or later.

The object has two parts, and both are built from `layers`. Under `ambience` sits the background sound. Under `cues` sit short sounds keyed by event, such as `done`, which plays when Claude finishes a turn unless the user stopped it or queued another message.

```javascript
const sound = {
  ambience: { layers: [{ wave: 'brown', drone: true, gain: 0.2 }] },
  cues: {
    done: { layers: [{ wave: 'bell', notes: ['C5', 'E5', 'G5'], step: 0.15, gain: 0.3 }] },
  },
}
```

The ambience here is soft noise, and the cue is three bell notes. Four layer fields control timing and loudness:

| Field | Effect on the layer |
| :- | :- |
| `drone: true` | Plays without a break |
| `scatter` | Plays now and then |
| `gain` | Sets loudness, from 0 to 1 |
| `step` | Sets the seconds from one note to the next |

The noise therefore runs continuously at a gain of 0.2, while C5, E5 and G5 start 0.15 seconds apart at a gain of 0.3. Swapping `drone` for `scatter` would make a layer intermittent. The other waves, fields and ranges are defined by `ThemeSound` in the types for your build, so look there before using a value this example doesn't show.